A shell script built entirely on the `ant` CLI can cover organization info, members, invites, workspaces, API keys, rate limits, service accounts, federation and analytics in the Claude Admin API, but it meets a gap at customer-managed encryption keys (CMEK). No CLI command is listed for creating or validating an external key. That step has to go over REST, at `/v1/organizations/external_keys`, or through an SDK release from August 26, 2026 on, where the Python accessor is `client.beta.organization.external_keys`.